**Why a session with agent teams may start in Code Mode**

A Claude Code user who runs sessions with agent teams on, and who switched Code Mode on earlier, will find those sessions starting in Code Mode after an update. The same user may notice that a larger share of sandboxed commands in Code Mode now prompt for permission or get refused. Both effects come from Claude Code 2.1.326, the release that added support for turning on Code Mode while agent teams are enabled and tightened its permission checks.